The two-word message below, with type `not_found_error` and status 404, can come from any Claude Compliance API endpoint, list endpoints included:

```text
Not found
```

It indicates that the request did not authenticate or that the path does not exist. It does not report a deleted resource. The Security posture endpoint, `GET /v1/compliance/organizations/{organization_id}/security_posture`, is an exception: a bare `Not found` there has other causes and does not mean that authentication failed.